An authentication problem in a Zoom Video SDK for Linux app can be matched to its error code by cause. A missing token gives 1002, Auth_Empty_Token. An invalid token gives 1003, Auth_Wrong_Token, while one that has expired gives 1004, Auth_Expired_Token. The description "Authentication failed" belongs to 1001, Auth_Error. When an operation succeeds, the code is 0, named Success. These values appear in the error code table of the partner-built Zoom plugin's Linux guide.